**Q: Say a total in the consolidated dataset looks off. How would I tell whether Claude for Manufacturing's ID cleanup caused it?**

Check the data quality report. The second of two hard rules in the `data-consolidate` skill's join-keys reference is that every normalization applied is logged and reportable. For each rule that fired, such as trimming whitespace or stripping a revision suffix, the report names the rule, says how many records it touched, and gives an example of the value before and after.

The reference explains the requirement this way: "A silent normalization is indistinguishable from a bug." The first time a total looks wrong, that log is the only way to tell the two apart.